**Two Claude Code things I want to track at the org level: the switch for reacting to MCP server events, and the one for phone simulators. What are they called in the compliance feed?**

The first is `claude_code_mcp_events_enabled`. It records a change to the setting that lets members have Claude Code watch MCP (Model Context Protocol) servers for events and act on them.

The second is `claude_code_desktop_mobile_simulators_enabled`. It records a change to the setting that lets members, and Claude on their behalf, use mobile simulators in Claude Code Desktop.

To track them, page through `GET /v1/compliance/activities` in the Compliance API and match these `type` strings in the `updates` array of each `ClaudeOrganizationSettingsUpdated` activity. Both entries have optional `current_value` and `previous_value` fields, each a boolean or null.